**I've removed VM and disk permissions from everything sessions touch. Is there an indirect path I could still be missing around the Agent Proxy?**

Check identity and grant rights. In a deployment of Claude Code's self-hosted Agent Proxy (public beta), an identity that sessions can use must not be able to run workloads as, assume, impersonate, or create credentials for the identities used by the proxy's VM or the orchestrator.

Granting is ruled out too. Such an identity must not be able to give anyone those rights, or hand out any role or permission in the cloud projects, accounts, Kubernetes clusters, and secret managers involved. Otherwise a session could grant back what you removed. Review the runners' identity, the proxy's cloud identity, and credentials in bundles or the secrets file.